**Several rules apply and the strictest is taken**

When more than one approval rule applies to a GitHub pull request, the strictest is taken, and approvals are then counted. The rules come from the policy file as it stands on the default branch. Afterward, the pull request shows a check, a comment that gives the reasons, and, where the policy permits it, an approving review. This sequence is the evaluation process of Claude Approvals, which Claude Ship offers in public beta on Team and Enterprise plans.